Project tags, the Claude Enterprise labels for reporting spend by cost code, split their permissions across roles. Creating tags and managing their values takes a Primary Owner, an Owner, or a custom role with Owner access or with Tags set to "Can manage." Viewing spend by tag takes a Primary Owner, an Owner, or a custom role with both Analytics view and Billing view access, and the report is at Organization settings > Spend > Usage > Spend by tag. Only the Primary Owner can create API keys.